**Which label tells server, dispatcher and sandbox pods apart?**

*Scripting the database swap for a self-hosted Claude Managed Agents restore on Kubernetes, and I'd rather use selectors than hardcode names.*

Use `anthropic.com/role`. The swap's `kubectl` commands match on three of its values: `server`, `dispatcher` and `sandbox`, as in `-l anthropic.com/role=sandbox`.

The same label finds the name of the server's Deployment, which you look up in the `cma-server` namespace and keep in a shell variable for later commands:

```bash
server=$(kubectl -n cma-server get deployment -l anthropic.com/role=server -o jsonpath='{.items[*].metadata.name}')
echo "$server"
```

Have your script check that output. When it comes back empty, confirm that `kubectl` is pointed at the right cluster before going further.